The Python SDK's `client.beta.organization.spend_limits.effective.list` call is the first step when a Claude Enterprise member's cap is raised temporarily for an incident. It reads the limit in force now, which you record so you can restore it later. Each returned row carries `scope`, `amount` and `period_to_date_spend`. The call needs an Enterprise Admin API key with `read:spend_limits`.

```python
client = anthropic.Anthropic()

effective_limits = client.beta.organization.spend_limits.effective.list(
    user_ids=["user_01AbCdEfGh"], period=["monthly"]
)

for effective_limit in effective_limits:
    scope = effective_limit.scope
    if scope.type == "user":
        amount = effective_limit.amount or "unlimited"
        print(f"{scope.user_id}: {effective_limit.period_to_date_spend} of {amount}")
```